Blank Metal is an AI-native engineering firm that helps enterprises take AI from pilot to production. It runs its own operations on Claude before deploying anything for a client. Wondr Health brought the firm in to build Wonda, an AI coaching layer. Elli Rader, Blank Metal's Chief Revenue Officer, said of Wondr: "They wanted to test how AI could help them scale their programs to serve more people without compromising the coaching quality that makes them who they are."